**Q: I clicked my team's Claude invite link and, instead of getting in, saw that my request was sent to my admin. Did I do something wrong?**

No. That message appears when a Claude Team or Enterprise organization has reached its seat limit. People who use the invite link at that point aren't added, and their request goes to an admin, who can approve it once a seat is free.

Link joins are normally automatic, and the seat limit is one of two exceptions. The other applies on some plans to people with a university email address, such as .edu or .ac.uk, who may need admin approval first.